Pausing Claude's use of an outside service and signing Claude out of it are separate goals with separate controls. For a pause, the user switches off the connector's toggle under **+** in the message box, which leaves Claude signed in to the service on that account and can be undone later. Anyone who wants Claude fully signed out has to go further and disconnect the connector.